**The prompt hook for Bash validation in plugin-dev**

For Bash validation, the plugin-dev hook migration guide for Claude Code plugins replaces a script with a prompt hook, one that an LLM evaluates. It runs on `PreToolUse` with matcher `"Bash"` and a timeout of 15, and it inserts the command through `$TOOL_INPUT.command`:

```json
{
  "PreToolUse": [
    {
      "matcher": "Bash",
      "hooks": [
        {
          "type": "prompt",
          "prompt": "Command: $TOOL_INPUT.command. Analyze for: 1) Destructive operations (rm -rf, dd, mkfs, etc) 2) Privilege escalation (sudo) 3) Network operations without user consent. Return 'approve' or 'deny' with explanation.",
          "timeout": 15
        }
      ]
    }
  ]
}
```

The LLM is asked to answer 'approve' or 'deny' and to explain why.